**What must be confirmed before a line is priced**

Even a part the plant has made before cannot be priced in Chain 1, the gated quoting sequence of Anthropic's Claude for Manufacturing plugin, until its design, tolerance reading and operation list are confirmed or an override is recorded. That confirmation, at step 8, is the third gate. Two come earlier: at step 4 the estimator sends the open questions (the first gate), and at step 5 the bid/no-bid is confirmed (the second). The `quote-build` skill describes this ordering in its approval gates.